A customer-support dashboard counts how many replies came from the backup model. The app sends `claude-fable-5-2` requests with the Claude API's beta `fallbacks` parameter, which re-runs a refused request on another model. The developer counts `fallback` content blocks, and the total looks too low.

Those blocks mark switch points, and sticky turns, which the fallback model serves with no switch marked, carry none. The served-by signal that covers them is an entry of type `fallback_message` in `response.usage.iterations`. Because the fallback model can itself refuse, the check must be paired with `stop_reason`. The name of the serving model is in `response.model`. In the TypeScript SDK:

```typescript
const fallbackRan = (response.usage.iterations ?? []).some(
  (entry) => entry.type === "fallback_message",
);
if (fallbackRan && response.stop_reason !== "refusal") {
  console.log(`Served by ${response.model}`);
}
```